**One region's storage says `not_configured` and another says `pending` with an empty `failed_checks`. What's the difference, and did the second one pass?**

These are region statuses of the `storage` control in Google-managed data controls, the beta Claude API settings for Claude on Google Cloud's Agent Platform. `not_configured` means no bucket is set for that region. `pending` means the region is verifying the bucket you configured. A `pending` status includes `failed_checks`, an array of the checks that the latest reported verification attempt failed. An empty array says only that none has failed, and the region is still verifying. The status for a bucket that passed verification and is applied by the region is `active`.